**Our parser for the Compliance API Activity Feed requires `organization_id`. It crashed on an `account_deleted` row. Bad data?**

The data is valid, and the field should be nullable in your schema. `account_deleted` is one of several activities tied to a member's account and not to any single organization, so its `organization_id` is `null`.

Coverage of these account activities depends on email domain. The feed records them only when the member's address is on a domain that your parent organization has verified. That restriction has a history: up to roughly 17:00 UTC on November 13, 2026, the feed could record them for members on other domains as well. Entries from that period were not removed, so older pages may still contain account activities for unverified domains.